**Is it right that Airtree found Claude Cowork gets more useful the more systems you plug into it?**

Yes, that is what Airtree reported. Jackie Vullinghs, a Partner at the venture capital firm, told Anthropic that the team had found "Claude Cowork's value scales with the number of systems you connect it to." Airtree's experience came from linking Cowork to Notion, Slack, Google Drive, Affinity, Gmail, Granola, Harmonic, Canva and Webflow, as well as to a personal CRM that Vullinghs built with Claude Code. Vullinghs said the firm's biggest wins came from surfacing information that used to be siloed in separate systems.